Members of a HIPAA-ready Claude Enterprise organization who run Claude Code or Claude Cowork on their own computers, known as local mode, gain a model option under Anthropic's Business Associate Agreement (BAA) once the HIPAA configuration is applied to both products. Having zero data retention (ZDR) for Claude Code removes that option from Claude Code, except where Anthropic has given the organization express authorization. The models in question, which need 30-day data retention, are Anthropic's Covered Models.